Taking screenshots and controlling the mouse and keyboard both depend on permissions granted to the terminal when the agent of the computer-use-best-practices quickstart (anthropics/claude-quickstarts) runs. On its first run, the agent's preflight brings up the relevant panes under System Settings → Privacy & Security. macOS picks up the change only after the terminal has been fully quit and reopened. The permission for screenshots is Screen Recording, and the one for mouse and keyboard control is Accessibility.